**Making slide decks and designs in a third-party deployment**

An organization on a third-party (3P) deployment of Claude Desktop that wants people to build slide decks or designs with Claude, then edit them without leaving the app, needs at least two settings. One is `artifactsEnabled`. The other is `artifactsSlidesEnabled` or `artifactsDesignEnabled`, and both of those can be set together. Neither feature was on by default when it arrived in beta on 2026-11-24 in v7.37095.0, under the names Design and Slides.